**401 `authentication_error`: relinking comes last**

401 `authentication_error` on a request made with a customer's access token means that the token expired, was replaced by a refresh or was revoked. In Claude Platform linked billing (beta), begin by resending with the customer's newest access token or by refreshing the OAuth tokens. Link the customer again only when one of these holds:

- their profile shows as **Unlinked**
- you hold no refresh token for them
- the refresh returns `invalid_grant`